To find out how the server evaluated a particular tool call in Claude Managed Agents under the auto permission policy, a user can look at what is reported for that call. This policy lets the server run, deny, or pause each agent or MCP tool call for approval. According to Anthropic's changelog of September 10, 2026, the evaluation of each call is reported in tool use events.